Chat and command-channel events are declared but not acted on in the Zoom plugin's session-join example for the Zoom Video SDK on Linux, where the `BotDelegate` class gives them empty bodies. New messages, deleted messages and privilege changes map to `onChatNewMessageNotify`, `onChatMsgDeleteNotification` and `onChatPrivilegeChanged`. Received commands and the channel's connection result map to `onCommandReceived` and `onCommandChannelConnectResult`.

```cpp
virtual void onCommandReceived(IZoomVideoSDKUser*, const zchar_t*) override {}
virtual void onCommandChannelConnectResult(bool) override {}
virtual void onChatNewMessageNotify(IZoomVideoSDKChatHelper*, IZoomVideoSDKChatMessage*) override {}
```